One holding can't be matched on the risk platform, and a tired advisor answers the follow-up with "you choose." The portfolio-rebalance-review skill in Anthropic's Claude for Financial Advisors plugin does not accept that as naming a proxy, the security that stands in for an unresolved position. The phrase authorizes a substitution without making one. Picking the stand-in is a selection judgment the skill doesn't make, and the proxy sets the base that every drift, risk and concentration figure is read against. Claude is told to put the choice back: what the security search returned, what each candidate is, and that excluding the position needs no pick. If pressed again, Claude is to say so plainly and ask again. The position stays unresolved until the advisor names a security or excludes it.